"Access blocked" is a message that can appear on a Google page while you set up Claude Models on Google Cloud (Anthropic managed), the Claude API run by Anthropic and reached through a Google Cloud project. The fix belongs to an administrator. Ask your Google Workspace or Cloud Identity administrator to allow the Claude Console in Google Workspace.